**Q: I know Claude Code's interactive messages `Could not verify` and `Could not re-enter` for worktree resumes. What are the headless versions?**

In non-interactive `claude -p` runs and the Agent SDK, both become errors with different wording:

- `Error: could not verify worktree <path> for this resume, so the resume was aborted...` corresponds to `Could not verify`.
- `Error: ...The worktree binding is kept.` corresponds to `Could not re-enter`.

An `Error:` message in these modes means Claude Code refuses the resume and stops. That differs from the interactive `Could not verify` case, where the session continues in the current directory without isolation. The binding mentioned in the second error is the session's link to its git worktree.